Ben, a sales engineer, attaches a 12 MB product manual in PDF form to a Slack message and asks a question about installation steps. The assistant's reply seems to draw only on what he typed, with nothing from the manual.

The file was too large. Claude Tag, Claude working in a Slack workspace, can't read a PDF over 5 MB or an image over about 3.75 MB. When an attachment exceeds its limit, Claude answers from the rest of the message.

There are three ways to hand over larger material: resize an image, split a PDF, or paste the text. Ben splits the manual so the installation chapter comes in under 5 MB, attaches that part in a reply in the same thread, and asks again. For a short passage, pasting the text directly would work as well.